A project manager at a construction firm keeps leaving site-coordination calls unsure who agreed to do what. She asks her in-house developer, Lena, for something that sits in the Zoom call and afterward hands over a to-do list and a short recap.

The Zoom plugin's `meeting-sdk/linux` skill lists an AI meeting assistant among its production architectures for the Zoom Meeting SDK for Linux, a C++ SDK for headless bots that join as visible participants. The flow has five steps: join the meeting, transcribe in real time, run AI analysis, extract action items, and generate a summary.

Lena's to-do list corresponds to the action-item step, and the recap corresponds to the final summary step. The skill refers to scenario 3 in `concepts/high-level-scenarios.md` for this design.